Elena's default for new workloads is to deny all outgoing traffic and approve destinations one at a time. She is deciding whether to treat the proxy pod for Claude Code sessions the same way.

For the Claude Code self-hosted Agent Proxy on Kubernetes, the recommended approach runs the other direction: leave the pod's outbound access open and block the address ranges that sessions don't need. In a NetworkPolicy, that looks like this:

```yaml
egress:
  - to:
      - ipBlock:
          cidr: 0.0.0.0/0
          except:
            - <blocked-range>
      - ipBlock:
          cidr: ::/0
          except:
            - <blocked-ipv6-range>
```

If Elena does need an allowlist, it includes the proxy's documented outbound paths, without `claude.ai` and `downloads.claude.ai`. Under either approach, if the pod has its own cloud identity, she keeps the endpoint that serves its credentials reachable.